A loaded configuration profile, the named settings file that the Anthropic SDK and the `ant` CLI both read, wins over environment variables on a field-by-field basis. Any field that the profile sets explicitly keeps its value. Any field that the profile omits can be filled from the environment. In Workload Identity Federation, for instance, `ANTHROPIC_WORKSPACE_ID` supplies `workspace_id` only when the active profile does not set `workspace_id` itself.